`claude_code_approvals_org_settings_updated` is a Claude Compliance API activity (`GET /v1/compliance/activities`) recording that Claude Approvals was set to on or off for the whole Claude organization. The actor explains the cause. A person as actor set it in the organization's settings. A `system_actor` means a policy file in one of the organization's repositories turned it on. An `anthropic_actor` means Anthropic staff turned it off. The last two cases happen only where the organization had no saved value.